A head of data science must pick which language model will write customer-facing messages at high volume. Everyone on her team has a favorite, and finance worries about the bill. She needs a way to compare models that brand loyalty can't sway.

Apollo, the sales engagement platform, settled this with a blind test. Tyler Phillips, Apollo's AI Product Lead, who had personally chosen Claude for his own writing, designed it. "We conducted a blind test, evaluating models across four metrics: accuracy, clarity, relevance, and tone," he said in Anthropic's customer story. Apollo had initial concerns about cost because of its high messaging volume, but Claude 3.5 Haiku won with a 76% preference rate among Apollo users, well ahead of competitors. "Haiku had the highest preference rate by far," Phillips said, and Apollo chose Claude.